Suppose an administrator pauses a coworker's morning agent job on self-hosted Claude Managed Agents and later wants it running again with a different prompt. The administrator could also have read or archived it, but can't resume it, change it, or trigger a manual run. The coworker has to do that, because updating, unpausing, and manually running a scheduled deployment are reserved for whoever created it.